The reset schedule for a paid Claude plan stays the same after a subscriber continues working past a limit at pay-as-you-go rates. Any session limit keeps its five-hour reset, and weekly limits keep their once-a-week reset. Paying for that extra work neither brings a reset forward nor pushes it back, because usage credits, the feature on Pro, Max, and Ultra that covers it, don't affect reset timing.